**Q: Is there an actual Rust SDK for the Model Context Protocol, or do I have to write the protocol handling myself?**

There is one. The Model Context Protocol (MCP) SDK for Rust is the `rmcp` crate. It offers features for three things: implementing a server, procedural macros, and the stdio transport, which carries messages over standard input and output. The MCP weather server tutorial for Rust builds on it and enables those features in `Cargo.toml`:

```toml
rmcp = { version = "3.4", features = ["server", "macros", "transport-io"] }
```

With that crate, the tutorial builds a server exposing two tools, `get_alerts` and `get_forecast`, and connects it to Claude for Desktop as the host. Check your toolchain before starting, because `rmcp` declares Rust 1.88 as its minimum version.